The Clear Street Studio connector's listing in the Claude marketplace gives four example prompts:

- "What are my largest positions across all accounts today?"
- "Show me yesterday's filled orders in account ABC123."
- "Summarize P&L for my entity this month."
- "Is TSLA on the easy-to-borrow list, and what locates do I have open?"

They cover positions, orders, profit and loss (P&L) and securities lending in turn.